`defer_loading`, which holds a tool's definition out of the system-prompt prefix until tool search discovers it, has no effect on how the strict mode grammar is built on Claude 5.5 and earlier models. In the Claude API, that grammar comes from the complete tool list, whether individual tools are deferred or not. As a result, dynamic tool loading on those models preserves grammar caching in addition to prompt caching.